`client.subscribe()` starts an event subscription in the example Python client SDK of SEP-3415 (MCP Events Extension, non-normative appendix, created 2026-10-05). It takes an event `name` and `arguments` and returns a subscription object. Iterating over that object with `async for` yields events regardless of the delivery mode (poll, push or webhook), and `sub.cancel()` unsubscribes.

```python
sub = await client.subscribe(
    name="email.received",
    arguments={"from": "*@anthropic.com", "redact_pii": True},
)

async for event in sub:
    details = await client.call_tool("get_email", {"id": event.data["messageId"]})

await sub.cancel()
```